To give Claude new instructions partway through a tool runner loop, avoid editing the system prompt that was already sent. Take control of the message history from the runner and place a new system message directly after the tool results of the turn. This relies on the model supporting mid-conversation system messages and tool changes. The tool runner itself is a beta SDK helper that automates the tool-use loop.